Thirty seconds is the floor and 10 minutes the usual value for the default timeout of a non-streaming Claude API request sent from the Anthropic C# SDK. What moves a request toward the low end is its token cap: when `MaxTokens` is below 20,000, the default shrinks. If that doesn't fit one specific call, override it there with `await client.WithOptions(options => options with { Timeout = TimeSpan.FromSeconds(42) }).Messages.Create(parameters);`, where `parameters` is the request's `MessageCreateParams`. The client that `WithOptions` was called on keeps its own settings.